Does removing a session from a self-hosted Claude Managed Agents server also erase what Claude concluded about it? It does not. The record of Claude's examination of that session for risky behavior remains in your database after the deletion. These retained records are the reviews that risk detection produces.